Steering the behavior of Claude Haiku 5.5 is done through the prompt and not through sampling settings. A developer moving Messages API code from Claude Haiku 4.5 or an older Haiku model to `claude-haiku-5-5` writes the desired behavior into the prompt and deletes three fields from each request: `temperature`, `top_p`, and `top_k`.